Aisha is a platform engineer whose company already runs its data and workloads with one large cloud vendor. A department head wants staff to start delegating file-based tasks to Claude, and Aisha asks whether that access can go through the cloud the company already uses.

Claude Cowork, Anthropic's product that completes tasks across a user's files and tools, supports two paths. An organization can use a Claude account, or it can use its own cloud provider. For the second path, Claude is accessed through Amazon Bedrock, Gemini Enterprise Agent Platform or Microsoft Foundry. Anthropic summarizes the option as "Runs where your data lives." Aisha's next step is to check whether her company's vendor offers one of those three services and choose between that route and a Claude account.